Before offering a scientist prompts for new research ideas, it helps to know their field, their strengths, and their limits on time, resources and freedom to start fresh rather than extend existing work. Motivation matters too, whether it lies in building tools, finding fundamental principles, solving practical problems or understanding dynamic processes. The scientific-problem-selection skill in Anthropic's Bio-Research plugin instructs Claude to collect this information in 5-10 minutes of discovery questions, which form Phase 1 of its Intuition Pumps workflow.